**When Claude asks again about a link you typed**

A prompt about a link that Claude could fetch earlier, even one you typed, can follow a mode change in the middle of a Cowork task on your computer. It can happen after leaving either of two modes. The one where an automatic check reviews every fetch, and may block it or ask you, is Auto. The one where any link is fetched with no question is Skip all approvals. Older Claude Desktop versions and cloud tasks may behave differently, and organizations using their own model provider follow admin settings instead.